Coworking alongside the Anthropic team, talks and workshops, and a closing Founder Salon made up the program that Anthropic announced for an event during SF Tech Week. The dates given were October 6–8, 2026, and Anthropic said the event was built for the next generation of great AI companies. It appeared on the page for Claude Startups, Anthropic's early-stage founder program, as Claude Founder House San Francisco.